**Q: I suspect my server has to be up before I paste the Request URL into my Slack app's Event Subscriptions page. Is that why I'm seeing "Your URL didn't respond"?**

A: Yes, the order matters. Saving the Event Subscriptions URL makes Slack send a `url_verification` POST immediately. If nothing is listening on your tunnel at that moment, Slack shows "Your URL didn't respond" and the URL won't save. For the Slack × Claude Managed Agents bridge in Anthropic's claude-quickstarts repository, start the bridge first:

```bash
bun run dev
```

Once it's running behind the tunnel, paste the Request URL and save it, so that the verification request has a server to answer it.